# How to expose the Chat SDK × Managed Agents quickstart beyond localhost

These steps apply to `managed-agents/chat-sdk` in `anthropics/claude-quickstarts`, a browser research chat that pairs the Chat SDK web adapter with Claude Managed Agents sessions.

**1. Find where identity comes from.** A browser request proves nothing about its sender, so the quickstart resolves identity in the `getUser` function in `src/bot.ts`. The web adapter calls `getUser` on every POST to `/api/chat`. `src/app.ts` applies the same check, through `authenticate`, ahead of `/api/activity`, `/api/sessions` and `/api/history`. If `getUser` returns `null`, all of these routes answer 401.

**2. Understand the demo default.** As shipped, `getUser` treats every caller as one user named `local`. That is right on `localhost` and wrong anywhere else: whoever can reach the port can run research turns on your bill, list your sessions and replay their transcripts. `src/main.ts` binds to the loopback address `127.0.0.1` by default for this reason.

**3. Swap in a real lookup.** Before opening the port to others, replace `getUser` with your actual session lookup, such as NextAuth, Clerk or a session cookie.

**4. Scope sessions to the resolved user.** The session routes also need to be limited per user. One approach given in the quickstart's `skill.md` has two parts:

- Write the user ID into the session's `metadata` when the session is created.
- Filter on that value in `listSessions` and in `ownedSession`, the gate in `src/managed-agents.ts` that session-touching routes pass through.